The move check in standalone Claude Design flags design system files that block a move to Claude. Each message has its own fix:

- Too large for an artifact: shrink or remove them.
- With a name an artifact can't use: rename them.
- A kind an artifact can't hold: convert or remove them.
- Can't go in a design system artifact: remove them.
- Can't be opened: save them again, or remove them.
- With characters that can't be read: fix or remove them.
- Contents missing: remove them.